**Q: Oversized spans just get their tail chopped off, right? How do I tell which ones were cut?**

That holds only for tool spans. In Claude API OpenTelemetry tracing with Full content (prompts and responses included), the Anthropic SDK or the Claude API shortens any span whose content is over the limit, which is 0.75 MB by default. What gets removed depends on the kind of span:

- **Request spans** drop the system prompt and the earliest messages first.
- **Tool spans** drop blocks from the end of the result.

To find shortened spans, filter on `anthropic.content.truncated`, which is set to `true` on them. Raise or remove the limit if your observability platform accepts larger payloads.